**Is there a way to set permissions once for a whole `claude -p` run? My `--allowedTools` list keeps growing.**

Yes. Claude Code's non-interactive mode (`claude -p`) accepts a `--permission-mode` flag, which sets a baseline for the entire session so you don't have to name tools one at a time. Modes you can pass include `auto`, `dontAsk`, and `acceptEdits`. In `auto`, a classifier reviews most actions; `dontAsk` denies calls that would otherwise prompt, although a mod you installed can still approve some of them; and `acceptEdits` lets Claude write files without a permission prompt.

This command applies lint fixes with `acceptEdits` as the baseline:

```bash
claude -p "Apply the lint fixes" --permission-mode acceptEdits
```